**Which setting puts the console link into risk detection emails?**

It's `console.url`. If the emails from your self-hosted Claude Managed Agents server arrive without a link to the console, set `console.url` and apply the change.

The value must be an `https` address made of only the scheme, host, and port. The server log reports two mistakes with it:

| Log text | Fix |
| --- | --- |
| `console.url is not an https URL` | Switch to an `https` address. |
| `console.url carries a path` | Drop the path, and keep the scheme, host, and port. |

After you correct either error, restart the server in the same way as when you set up email.